When a security control does not appear in an organization's security posture from the Claude Compliance API, its absence must not be counted as a pass. Some controls have no entry at all; one case is a control about a feature that the organization cannot have. The list itself always has at least one item, since it is never empty. That list is the `controls` array of objects in the `SecurityPostureRetrieveResponse` returned by `GET /v1/compliance/organizations/{organization_id}/security_posture`.